**Q: Our buyer already collected bids for the coating and picked a vendor. How does that reach the quote in the Claude for Manufacturing plugin?**

A: Where the `supplier-quote-request` skill ran a sourcing event for that outside-processing line and the buyer recorded a decision, the quote-build skill treats the line as *sourced*. It prices from the awarded break in the selection record, which is defined in `shared/contracts/supplier-bid.md`. On the internal sheet it cites the supplier, `bid_ref`, the bid date, `decided_by` and `decided_at`. The production lead time goes into the date check. The supplier's name and price stay off the customer quote. Both conditions must hold: a sourcing event was run and a decision was recorded.